Why might a support triage agent be paused again soon after an administrator resumed it? In Claude Managed Agents risk detection, resuming does not guarantee that the agent stays active. Under one condition, the check that follows the resume is able to put the agent back on pause. That condition is that automatic pause is turned on.